Push-based (webhook-triggered) and pull-based (scheduled) Claude ticket routing are selected according to the support ticketing system in use. With push-based routing, the ticketing system sends a webhook event to your routing service. With pull-based routing, your code retrieves the latest tickets on a given schedule. The choice between them depends on what APIs the ticketing system provides, so review those APIs when deciding. Under either approach, the routing script needs to be wrapped in a service.